Check `inference.provider` first when you want a self-hosted Claude Managed Agents server to run a model newer than its own release. The setting names where model calls go, and its value determines the work involved. `anthropic` and `bedrock` usually need nothing, `vertex` and `foundry` need an addition to `model_id_overrides`, and `gateway` needs an addition to `model_map`. Restart your servers after changing any setting.